# The Zoom Meeting SDK wrapper for React Native and its support boundaries

The partner-built Zoom plugin in the GitHub repository anthropics/knowledge-work-plugins is a Claude plugin for planning, building and debugging Zoom integrations. Its Meeting SDK skill includes a setup guide for React Native. The guide centers on one npm package, `@zoom/meetingsdk-react-native`, which it calls the wrapper, as distinct from the native iOS and Android Meeting SDKs.

Installation is the first step and takes a single command:

```bash
npm install @zoom/meetingsdk-react-native
```

The second step asks developers to respect the documented support boundaries, and there are three of them. React Native support is currently documented up to version `0.75.4`, so a later release lies outside the documented range. Expo is currently not supported. For Android, the baseline taken from the docs is `minSdkVersion = 26` and `targetSdkVersion = 35`.

The first two limits are both worded with "currently", which means they describe the state of support at the time the guide was written.

| Boundary | Value in the Zoom plugin's guide |
|---|---|
| React Native version | Currently documented up to `0.75.4` |
| Expo | Currently not supported |
| Android `minSdkVersion` | `26` |
| Android `targetSdkVersion` | `35` |

These boundaries come directly after installation in the guide's order, ahead of version alignment, provider initialization and platform prerequisites.